**I always assumed a restarted container has to open a brand-new agent session. How could I even tell whether the hosted Claude Agent SDK agent picked up the old one?**

Compare the `session_id` values. A restart does not force a fresh session when the session data survives on disk. In the Docker tier of the Claude Cookbook "Hosting your agent" notebook (May 22, 2026), every request went to `/sessions/demo-1/messages`, and the result event after `docker compose restart` carried `"session_id": "77597263-a169-4236-b3d4-8ec14f90fd2b"`, the same value as the two turns before the restart.

Two identifiers are involved. `demo-1` is the session name that the caller puts in the URL, and the UUID is the Claude Agent SDK's own session ID. An unchanged UUID shows that the notebook's Python server resumed the existing SDK session for `demo-1`. This worked because a volume mount preserved `/data`.